**I'm writing a config file that maps each platform to its Claude Opus 4.5 ID. Which platforms need a special format?**

Two of them break from the plain `claude-opus-4-5-20251101` and `claude-opus-4-5` strings.

Claude Models on Google Cloud (Google managed) puts an @ before the date:

```
claude-opus-4-5@20251101
```

Amazon Bedrock uses a Bedrock-style ID with a prefix and a version suffix:

```
global.anthropic.claude-opus-4-5-20251101-v1:0
```

On Bedrock, Claude Opus 4.5 lives on the `bedrock-runtime` endpoint, and you call it through the InvokeModel and Converse APIs. The @ format applies only to the Google-managed offering; the Anthropic-managed Google Cloud offering keeps the hyphenated dated ID. Since Claude Opus 4.5 is deprecated and retires on January 22, 2027, these config entries have a limited life.